**My stream handler waits for `message_stop` to grab the stop reason and output tokens from Claude, but that event looks empty. Did I miss something?**

The values come one event earlier. In a Claude Messages API stream (a request with `"stream": true`, returned as Server-Sent Events), the stop reason and the output token count arrive in `message_delta`. The `message_stop` event then ends the stream:

```
event: message_delta
data: {"type":"message_delta","delta":{"stop_reason":"end_turn"},"usage":{"output_tokens":12}}

event: message_stop
data: {"type":"message_stop"}
```

Read the stop reason from `delta.stop_reason` and the count from `usage.output_tokens` in the `message_delta` JSON. In this example they are `end_turn` and 12. Move that logic to your `message_delta` handler and treat `message_stop` as the end marker.